`session_name: email`, used with `assume_role` on an Amazon Bedrock upstream, makes Claude apps gateway (running Claude Code v2.1.281 or later) assume the configured IAM role once per developer per hour, naming the session after the developer's email. The gateway signs that developer's requests with the resulting credentials, so AWS sees them under this principal:

```
arn:aws:sts::<account>:assumed-role/<role>/<email>
```

Viewing spend for each such principal takes an AWS billing export that includes IAM principal data, a capability AWS calls IAM principal cost allocation.